List Connector RBAC Roles is an endpoint of the Claude Connectors API, which is in beta for Claude Enterprise organizations only. It is called as `GET /v1/organizations/connectors/{connector_id}/rbac_roles` and reports, for a single Connector, what each of the organization's RBAC Roles grants. The one path parameter, `connector_id`, is a string holding the Connector's ID, and that ID begins with the prefix `mcpsrv_`.